**Q: Hello! I got the MCP connector working against the Claude API last week and love it. My manager now wants everything on either Bedrock or Vertex. Which one should I ask for?**

Neither will give you that feature. The MCP connector is not supported on Amazon Bedrock or on Google Cloud Vertex AI. It is offered on the first-party Claude API, Claude Platform on AWS and Microsoft Foundry, and it is in beta on all three.

If the goal is to be on AWS, note that Claude Platform on AWS is separate from Bedrock: it is Anthropic-operated with same-day parity, and it has the connector. If you must use Bedrock or Vertex AI, either keep these calls on the first-party Claude API or take a different approach.